The Admin API handles two of the three steps when you set up a Google Cloud Storage bucket as customer-owned storage for Enterprise Frontier Safeguards (EFS, beta). It registers the bucket at the start and activates it at the end. In between, you create the bucket with a Terraform file, and that file comes from the Claude Console. If you skip the Admin API, the Console method is to create the bucket with Terraform and then connect it in the Claude Console.